**Test specification: the follow-up message builder for a Claude API agent**

The component under test takes Claude's latest response and assembles the next request. Client tools are run by the application, which answers each `tool_use` block with a `tool_result` block. A server tool counts as waiting when its `server_tool_use` or `mcp_tool_use` block has no result block.

| Test | Previous response | Required follow-up |
| --- | --- | --- |
| 1 | Three `tool_use` blocks | Three `tool_result` blocks, one for each |
| 2 | One `tool_use` block; the app wants to add a note | `tool_result` first, text afterward |
| 3 | Several `tool_use` blocks | All results in one user message |
| 4 | `stop_reason` `tool_use`, server tool waiting | Only `tool_result` blocks, one per client `tool_use` block |
| 5 | `stop_reason` `pause_turn`, server tool waiting | No user message; request ends with the paused response as an `assistant` message |

**What each test guards against.** A builder that fails test 1 or test 2 provokes `tool_use ids were found without tool_result blocks immediately after`, which arises when an ID is unanswered or when `tool_result` isn't the first content block.

Test 3 protects parallel tool use. Results delivered one per turn are the likely reason that Claude works sequentially when parallel calls would serve better.

Test 4 tightens test 2. Once a server tool is waiting, the trailing note is no longer acceptable, because any content after the `tool_result` blocks leads to `was found without a corresponding ... block`.

Test 5 catches a builder that always appends a user turn such as "continue". After `pause_turn`, that extra message triggers the same `was found without a corresponding ... block` error and has to be removed.